# Questions an admin asks before using their own encryption key with Claude Platform

**What does holding my own key change?**
Anthropic encrypts your organization's data with a key that stays in a key management service you run: AWS KMS, Google Cloud KMS, or Azure Key Vault. This arrangement is called a customer-managed key, or CMEK. If you disable the key, Anthropic loses the ability to decrypt the data it protects within about an hour.

**Is the feature available to every organization?**
An organization has to be given access first. Two programs provide it: Enterprise Frontier Safeguards (EFS) and Enterprise Data Controls.

**We aren't using EFS. What are our options?**
Contact your Anthropic account team to get CMEK access without EFS. You can also apply for Enterprise Data Controls.

**What status and terms does EFS have?**
EFS is in beta. It is offered under the agreement you have with Anthropic, such as the Internal use only terms, the Commercial Terms of Service, and the Service Specific Terms.

**Do we set the key once for the whole organization?**
No. The unit of attachment is the workspace. In the Claude Console, you attach the key separately to every workspace that uses it.

**Which role can attach a key?**
Organization Admin. The exception is Claude Models on Google Cloud (Anthropic managed), where the person setting up the key needs `roles/claude.admin` instead. On that platform you open the Claude Console from the Google Cloud console and follow the steps for your own key when adding cloud resources. A bucket isn't required there in order to use a key.